# Decision Guide: Which Leaf Versions to Rebuild for an Event

Each Access Transparency event in an organization's transparency log is stored as a leaf that begins with a schema-version byte. The log is in beta and is served by the Claude Compliance API. To verify an event, you rebuild its leaf entry, which raises the question of which version byte to use.

Looking it up on the event is not possible. The Activity Feed does not report a leaf's version, and neither do the proof endpoints. Only the leaf's own bytes reveal it, in an entry bundle, the log's file of consecutive leaf entries. A verifier does not need that information, because the served event determines the candidates.

List the optional fields that the event has as strings. Rebuild under every version whose field set includes all of them, and under no other version. With no such fields, every version qualifies. Version `0x01` has no optional field. Version `0x02` shares its 11 required fields and adds the optional `user_profile_id`, which identifies the user profile that the accessed or preserved data was created under.

| Served `user_profile_id` | Action |
| --- | --- |
| Omitted or `null` | Rebuild under `0x01` and `0x02`, leaving the key out of both |
| A string such as `"uprof_01H7Z9W1CEpdPaGUP2rbg1XD"` | Rebuild under `0x02` only |
| The empty string | Rebuild under `0x02` only, with the empty string as the value |
| Any other JSON value | Reject the event |

In the first row the two entries hold the same JSON and differ in the first byte. When the key is included, the JSON has 12 keys and `user_profile_id` falls between `type` and `workspace_id`.

The event verifies when its inclusion proof matches the leaf hash of any one candidate.